A developer building on the Zoom Video SDK needs terms for the call itself, for how it is identified, for how a participant is authorized and for how media is controlled. According to the Zoom plugin's `build-zoom-video-sdk-app` skill in anthropics/knowledge-work-plugins, the call is a Session, a video session rather than a meeting. It is identified by any string the developer picks, called the Topic. Authorization comes from a JWT called the Signature, and audio/video stream control belongs to the MediaStream.